# Comparing the three groups of pause errors in `anthropic_beta_deployment`

When the Anthropic Terraform provider's `anthropic_beta_deployment` data source reads a paused Claude Managed Agents deployment (a configured instance of an agent), the failed run's error appears under `paused_reason.error.error`. The variants there fall into three groups by name: five "archived" errors, five "not found" errors and four others.

| Subject | "Archived" variant | "Not found" variant |
|---|---|---|
| Agent | `agent_archived_error` | none |
| Environment | `environment_archived_error` | `environment_not_found_error` |
| File | none | `file_not_found_error` |
| Memory store | `memory_store_archived_error` | none |
| Session resource | none | `session_resource_not_found_error` |
| Skill | none | `skill_not_found_error` |
| Vault | `vault_archived_error` | `vault_not_found_error` |
| Workspace | `workspace_archived_error` | none |

Environments and vaults are the only two subjects that appear in both columns. Agents, memory stores and workspaces have an "archived" variant alone, while files, session resources and skills have a "not found" variant alone.

Four variants fit neither naming pattern. They are `mcp_egress_blocked_error`, `organization_disabled_error`, `self_hosted_resources_unsupported_error` and `unknown_error`.

The groups differ in their names but share the same documented shape. All 14 variants are read-only attributes, and the provider's reference page lists no nested attributes under any of them. That holds equally for an "archived" variant such as `workspace_archived_error`, a "not found" variant such as `skill_not_found_error`, and an ungrouped variant such as `unknown_error`. The provider is in public beta, and Anthropic notes that breaking changes may require configuration updates.